`inference.gateway.format` tells a self-hosted Claude Managed Agents server which request format its model gateway accepts. The environment variable for it is `CMA_INFERENCE__GATEWAY__FORMAT`. It takes one of three values: `bedrock-invoke`, `anthropic-messages`, or `vertex-raw-predict`. The setting applies only with `inference.provider: gateway`, where it is required and has no default.

```yaml
inference:
  provider: gateway
  gateway:
    format: anthropic-messages
```

This fragment shows only the provider and format keys, not the other required gateway settings.